# Decision guide: can this tool call be async?

With async tools in the Claude Messages API, an application can answer a call with a running result (`status: "running"`) and send late results for the same call afterward. Ask three questions before doing so. A wrong answer to any of them leads to a 400 `invalid_request_error`.

**1. Is the tool a custom tool that the request defines?** If it isn't, as with the bash tool or the wait tool, the call takes one final result after the tool finishes. Running or late results return `only when the call's tool is a custom tool that the request defines`. Repair the conversation by replacing that call's results in `messages` with a single final one.

**2. Who made the call?** In programmatic tool calling, code that Claude wrote calls the tool, and such a call can't be async. A running result returns ``a `tool_result` for a call made by a program``. The code waits about 4 minutes:

* Work that ends within that time gets one final result when it's done.
* Longer work gets one final result within that time, stating that the work continues. Claude can collect the output through a later call, such as one to a status-reporting tool.

A slow tool can avoid the problem: with `allowed_callers` set to `["direct"]` or left out, Claude calls it directly, and direct calls can be async.

**3. Does the result hold `tool_reference` blocks?** Such a call accepts one result only. Even a lone `tool_reference` block in a running or late result returns ``a `tool_result` that holds a `tool_reference` block``. For the call's first result, wait until the tool finishes and send one final result with nothing but those blocks. Adding text, an image or a document triggers `cannot be mixed with other content`.